**Q: Two one-turn notes after the same tool results. Does the second overwrite the first?**

No, both reach the model, in the order they appear. With the Claude Messages API beta header `mid-conversation-system-clear-at-2026-08-21`, several turn-scoped system messages can follow the last user message back to back. For example, `messages` can end with these two entries after the `user` message holding the tool results:

```json
[
  {
    "role": "system",
    "clear_at": "next_user_message",
    "content": "Request independent reads in one turn."
  },
  {
    "role": "system",
    "clear_at": "next_user_message",
    "content": "The shell exited with status 137."
  }
]
```

The reminder renders first and the shell notice second. Both are cleared, and stop costing input tokens, once a later user message exists.